**How role paths are built in the Claude Compliance API**

The Roles part of the Claude Compliance API has three endpoints, and their paths nest inside one another. Each longer path begins with the whole of the shorter one, so learning the first makes the other two easy to derive. All three use the HTTP method GET.

The shortest path belongs to List Compliance Roles:

```
GET /v1/compliance/organizations/{org_uuid}/roles
```

Braces mark a placeholder that the caller replaces with a real value. Here the only placeholder is `org_uuid`, which identifies the organization whose roles are listed.

Appending a second placeholder narrows the request from a collection to one member of it. The result is Get Compliance Role, which retrieves the single role named by `role_id`:

```
GET /v1/compliance/organizations/{org_uuid}/roles/{role_id}
```

One more segment, the fixed word `permissions`, moves from the role itself to the permissions it has. This endpoint is List Compliance Role Permissions:

```
GET /v1/compliance/organizations/{org_uuid}/roles/{role_id}/permissions
```

Read from left to right, the longest path states a hierarchy: an organization, then its roles, then one role, then that role's permissions. The organization comes first in every case, which means that no role request can be addressed without an `org_uuid`. The endpoint names follow the same pattern. The two paths that end in a plural noun, `roles` and `permissions`, are the List operations, while the path that ends in an identifier is the Get operation.